A dog-grooming salon takes appointments through its Wix site and sells shampoo and brushes there too. The owner, Callum, would like to offer products to grooming clients and appointments to shoppers. He worries about messaging someone who cancelled, or sending one person the same offer twice.

The skill for this is `wix-stores-bookings-cross-sell`, part of the WiX Stores Sales & CRO - Automations.app plugin in the Claude marketplace. It designs an opt-in cross-sell for a business that uses both Wix Stores and Wix Bookings, which is Callum's setup. According to its description, the skill maps real order and booking events, and it excludes cancelled bookings and duplicate sends. Those two exclusions correspond to Callum's two worries: the client who called off an appointment and the customer who would otherwise receive a repeat message.